# Design note: planning a pricing-page working session in Claude Design

**Context.** Two designers and an engineer plan to draft a pricing page in Claude Design, where Claude generates a working design on a canvas beside the chat. One designer works entirely from a keyboard. The team has not agreed on a layout.

**Design system.** Before the session, the engineer runs `/design-sync` from Claude Code. That command syncs the team's design system, meaning its styles, fonts, and components, so that the page starts from existing components. The engineer first tidies the component code and completes an unfinished file. The quality of a design system import depends on its input, and a messy codebase or an incomplete file would be visible in the output.

**Layout choice.** The team will not debate layouts in the abstract. It will ask Claude for 2–3 options and compare them on the canvas, because looking at alternatives side by side settles an uncertain direction much faster than guessing does.

**Who edits.** The designers will take turns. Claude Design's support for two or more people editing one project at the same time is still basic, and it may not work reliably.

**Keyboard-only turns.** The designer who uses only a keyboard can duplicate a selected artboard or layer with Cmd+D (Ctrl+D on Windows) and move the current layer with Option (Alt on Windows) and an arrow key. Putting a new artboard, shape, note, or text layer on the canvas is different, since that takes a mouse or trackpad. For those additions, the designer will ask Claude in the chat, for example "Add an artboard for the mobile layout."